An accountant asks why Claude proposed consolidating a treasury wallet's outgoing ETH even though an old setup for exactly that appears in the list, while it passed over another wallet entirely. In TRES Finance, a rollup rule consolidates repetitive sub-transactions into one entry per interval, and every rule has a status. The tres-rollup-rules skill in the TRES Finance plugin for Claude Code tells Claude to note which (account, assetKey, direction) tuples are already covered by Active or Pending rules and to skip those, so coverage isn't duplicated. Disabled rules are ignored, because they are superseded versions and not live coverage. If the old ETH rule is Disabled, that tuple counts as uncovered. While reading the list, Claude also studies the existing rule names to learn the organization's naming convention.